The PDF Token Saver plugin for Claude, found in the marketplace on claude.com, names four kinds of material that it is meant for. These are papers, long reports with page numbers, several PDFs at once, and attached scans. The last item means that the plugin is not limited to linked documents, even though its basic workflow is pasting a PDF link and asking a question.